A QA engineer ran the first test pass of an inventory-agent exercise, saw several failures, and wonders whether she broke something. In Anthropic's StockPilot workshop (Code with Claude 2026), those failures are expected. The command she ran was:

```bash
uv run evals --agent before
```

It runs all 12 eval tasks against the original agent, locally on the raw Messages API, in about 9 minutes and without a deploy. The workshop says to expect about 71%. F1, the daily low-stock sweep, fails on its wall budget. F2, the promo reorder with a forecast, fails with "confidence stated qualitatively". F3, the batch low-stock alerts, comes out PASS-SLOW, which counts as half a pass in the score. R2, one of the basic read and write tasks, usually fails. These are the problems the rest of the workshop has her fix.